**Does changing a value bump the version number?**

An operations manager at a two-site machining company updated the export refresh time in her plant's setup and expected a version number near the top of the file to go up. It stayed the same, and she wondered whether her change had been saved.

In the Claude for Manufacturing plugin, the plant's setup is stored as a Markdown block headed `## Plant context`, and the onboarding skill's `config-profile.md` defines its format. That contract says the `Profile version` field increments when the schema changes, meaning the structure of headings and fields, and not when a value changes.

```markdown
- **Profile version:** 2
- **Configured:** 2026-09-08
- **Export refresh:** nightly, lands by 02:00 local
```

A new refresh time is a value change, so `Profile version` stays at 2. The field that a confirmed reconfigure updates is `Configured`, the date line below it.